Players of a text adventure type a move, the backend delivers it to the agent, and then the screen stays blank because the live feed is refused. The backend's role holds `UpdateSession` and nothing else.

Sending and receiving are authorized separately for Claude Managed Agents sessions on Claude Platform on AWS:

```text
POST /v1/sessions/{id}/events          UpdateSession
GET  /v1/sessions/{id}/events          GetSession
GET  /v1/sessions/{id}/events/stream   GetSession
```

`UpdateSession` lets the game post an event into the session, which explains why the moves get through. Reading events back, whether as a list or as a stream, falls under `GetSession`. A client that both sends and streams therefore needs the two IAM actions together. The fix is to add `aws-external-anthropic:GetSession` to the role's policy next to `aws-external-anthropic:UpdateSession`.